**How to hand-write the smallest useful hillclimb `state.json`**

Before building a full adapter (the code that turns a run directory into `state.json`), it helps to see how little the hillclimb renderer needs to produce `report.html`. In the `hillclimb/v2` schema, `metrics`, `variants` and `examples` are enough.

```json
{
  "schema": "hillclimb/v2",
  "metrics": [{ "id": "solved", "kind": "binary" }],
  "variants": [{ "id": "baseline" }, { "id": "v1" }],
  "examples": [
    { "id": "q1", "prompt": "Sort these dates.",
      "results": { "baseline": [], "v1": [] } }
  ]
}
```

1. **Name the metric.** Its `id` is mandatory and doubles as the key in `scores{}`. With no `label`, the legend shows `solved`. If you add a label, hold it to 14 characters or fewer, since the legend is narrow and truncates with an ellipsis.
2. **List the variants with only an `id`.** That string is the one required field. You can leave out `label`, `description`, `target`, `change_rationale`, `diffs`, `model`, `suspicious`, `errors`, `metrics` and `paired`.
3. **Put the baseline first.** Position decides roles: entry one is the baseline. This file has no `summary.best_variant`, so the final entry, `v1`, is assumed to be the winner. If you later append a `v2` that scores worse, add `"summary": { "best_variant": "v1" }`, or `v2` will be assumed best.
4. **Skip `perf_fields` for now.** Its absence makes the renderer fall back to its default set of runtime fields: `cost_usd`, `in_tokens`, `out_tokens`, `web_searches`, `tool_calls` and `latency_s`.